A setup script for a museum audio-guide product writes an encryption key policy, but one value is still typed in by hand from a sticky note. The developer wants to know where that value really comes from and whether the script can fetch it.

The value is the workspace's compartment ID, which the sample key policy for customer-managed encryption keys (CMEK) on Claude Platform on AWS needs in place of its `<COMPARTMENT_UUID>` placeholder. There are two ways to get it.

In the Claude Console, open the Data retention page at `https://platform.claude.com/data-controls/retention`, choose the workspace in the dropdown menu at the top, and copy **Compartment ID** under **Encryption key**.

For the script, the Get Workspace endpoint returns the same value in the `compartment_id` field. It is a different identifier from the workspace ID, which starts with `wrkspc_`.